**My repo dump won't fit in a single prompt, not even close. Is there a tested pattern for one model working through it piece by piece?**

Anthropic's internal defect-search benchmark used one on Claude Managed Agents. Its corpus was about 22 million tokens of source from 14 public Python packages, more than one context window holds, so it was divided into 201 parts.

A model working without subagents ran a separate session for each part, and each session was given the findings gathered so far. After the last part, one more session assembled the findings. That closing session ran without subagents and ended every configuration tested, including those where an orchestrator model delegated the parts to subagents. The runs took place between October 27 and November 4, 2026.